**Revyl plugin or Revyl CLI: where a task belongs**

Revyl users have two places to work. One is the Revyl plugin, listed in the Claude marketplace on claude.com, which lets Claude browse Revyl Atlas (Revyl's record of how an app behaves) and run live iOS and Android cloud devices. The other is the Revyl CLI, the command-line interface. The task decides which one applies.

| Task | Where it is done |
|---|---|
| Browse Revyl Atlas | Available in the plugin |
| Start or stop a live iOS or Android cloud device | Available in the plugin |
| Screenshot a running device to check a change | Available in the plugin |
| Build an app | Revyl CLI |
| Run tests | Revyl CLI |

The plugin's tool list matches this split. It has six tools:

- `list_apps`
- `list_device_sessions`
- `open_revyl_workspace`
- `screenshot`
- `start_device_session`
- `stop_device_session`

None of the six is a build or test tool, since building apps and running tests stay in the CLI.

One plugin action carries a condition. Starting a device draws on the organization's device time, and the Revyl listing states that Claude therefore starts a device only when the user asks for one. Someone who wants a screenshot of a change and has no device running needs to request a device first.